**Checking my reading of the Claude Code Base Action's PR review example: the review comment is posted by a separate step, and only when Claude's run succeeded?**

That's right. After the action's step (`id: code-review`), a second step uses `actions/github-script@v7` and runs only if the `conclusion` output equals `'success'`. It parses the JSON log whose path is in the `execution_file` output, extracts the review text, and posts it with `github.rest.issues.createComment`, authenticated with `secrets.GITHUB_TOKEN`. The code that fills `review` from the log is omitted here:

```yaml
- name: Extract and Comment PR Review
  if: steps.code-review.outputs.conclusion == 'success'
  uses: actions/github-script@v7
  with:
    github-token: ${{ secrets.GITHUB_TOKEN }}
    script: |
      const fs = require('fs');
      const executionFile = '${{ steps.code-review.outputs.execution_file }}';
      const executionLog = JSON.parse(fs.readFileSync(executionFile, 'utf8'));
      let review = '';
      // extraction from executionLog goes here
      if (review) {
        github.rest.issues.createComment({
          issue_number: context.issue.number,
          owner: context.repo.owner,
          repo: context.repo.repo,
          body: "## Claude Code Review\n\n" + review + "\n\n*Generated by Claude Code*"
        });
      }
```